An account executive has drafted a note to a customer whose team has started using one feature heavily, but he is stuck on the line that shows up in the inbox. His first attempt runs to fourteen words. The formats guide of the compose-outreach skill, part of the Common Room plugin in Anthropic's knowledge-work-plugins repository, says an outreach email's subject line should be 4-8 words, specific and curiosity-inducing. It should also reference the hook directly, meaning the particular thing about the recipient that prompted the message, here the feature usage. The guide's own template shows the pattern:

> Subject: Question about your [feature] usage

He can cut his draft down to that length and name the feature. The guide lists vague subject lines like "Following up" or "Quick question" among the things to avoid.